# Decision guide: PR Steward and auto-merge on bot pull requests

PR Steward is the Claude Code feature that pushes fixes to pull requests. For a bot listed in a github.com repository's `.claude/skills/steward/SKILL.md`, it normally starts by itself when a check on the latest commit fails or times out within 24 hours after the pull request is opened, reopened, marked ready for review, or pushed to. GitHub's auto-merge is an exception, and you have two ways to handle it.

**Keep the default if you want a person to decide each time.** With auto-merge on, PR Steward doesn't start by itself, because GitHub could merge the fix before anyone reads it. Someone with write access can still comment `@claude steward` to start it on that pull request.

**Opt in if you want automatic starts and your branch rules give the review you need.** Add the key under `steward:` on the default branch:

```markdown
steward:
  bot_authors: ["bot:renovate"]
  allow_auto_merge: true
```

Pull requests that PR Steward skipped before the key was added need another push from the bot.

**Check branch rules whichever you choose.** Leaving the key out doesn't guarantee that a person sees every fix. A fix can merge unread in cases such as these:

- `allow_auto_merge: true` is set.
- A person starts PR Steward on a pull request that has auto-merge on.
- Auto-merge is switched on after PR Steward has already started.
- The bot merges its own pull requests.

In each case, the repository's branch rules determine whether the fix needs a review before it merges. The key only governs whether PR Steward starts by itself.